**Moving a Claude fast mode client from Python to Go. Where did `max_retries` go?**

In the Go SDK it's `option.WithMaxRetries()`. This setting controls how many times the SDK automatically retries a fast mode (`speed: "fast"`) request that gets a `429` error, and the default is up to two retries. Each Anthropic SDK spells it in its own style:

| SDK language | Retry setting |
| --- | --- |
| Python | `max_retries` |
| TypeScript | `maxRetries` |
| PHP | `maxRetries` |
| Java | `.maxRetries()` |
| C# | `MaxRetries` |
| Go | `option.WithMaxRetries()` |
| Rust | `.max_retries()` |

A value of `0` makes rate limit errors fail immediately, but it also turns off retries for other transient errors, such as overloaded and internal server errors.